**Q: I just finished a call for one client and need to pick up another client's work. How do I point the regulatory-legal plugin from anthropics/claude-for-legal at it, and what happens if I mistype the name?**

Use `switch` with the matter's slug, which is its lowercase, hyphenated name:

```
/regulatory-legal:matter-workspace switch <slug>
```

The matter-workspace skill has Claude check first that `matters/<slug>/matter.md` exists. If a mistyped slug matches no such file, Claude is told to offer `/regulatory-legal:matter-workspace new <slug>`. When the file is there, Claude edits the `Active matter:` line in the plugin's practice-level CLAUDE.md, the practice profile, so that it reads `Active matter: <slug>`. As a last step, Claude shows you the matter.md summary so you can confirm that you are on the right matter.